Lena switched her real-estate agent so that Claude's scripts fetch property listings, yet her application still posts every bulky result back to Anthropic. She suspects that nothing was gained and that the model is reading it all anyway.

This flow is expected in Programmatic Tool Calling (PTC), the Claude API capability on the beta messages API in which Claude writes code that calls tools in a code execution container. The application sends tool results through the Claude API whichever caller made the call. According to the Claude Cookbook tutorial of November 24, 2025, the model sees only results of `direct` invocations, while results of `code_execution_20250825` calls are seen only by the container. Her Python code builds both kinds identically:

```python
tool_results.append(
    {
        "type": "tool_result",
        "tool_use_id": tool_use_id,
        "content": content,
    }
)
messages.append({"role": "user", "content": tool_results})
```

The `caller` field of each `tool_use` block shows which case applies.